`input_transformations` is the response array in which the Claude API lists each dropped thinking block when a request carries the `thinking-binding-controls-2026-08-01` beta header. The Java and PHP SDKs name it `inputTransformations`, and the C# and Go SDKs name it `InputTransformations`. It is useful when a conversation involving Claude Fable 5.2 switches models and back. Keep sending the whole conversation in that case: the API drops blocks that the current model can't read, leaves them unbilled, and the request succeeds.